`client.mute()` controls the current user's own audio in the Zoom Meeting SDK Web Component View: `true` mutes and `false` unmutes. Two related methods are host only. `muteAudio(userId, true)` acts on one specific user, and `muteAllAudio(true)` mutes everyone. The partner-built Zoom plugin in anthropics/knowledge-work-plugins awaits each of these calls in its Component View examples.

```javascript
await client.mute(true);  // mute
await client.mute(false); // unmute

// host only
await client.muteAudio(userId, true);
await client.muteAllAudio(true);
```